**How much history gets re-read decides the saving**

A small bug-report triage agent on Claude Sonnet 5.5 would have cost 7.3x as much in tokens per task uncached, while Claude Haiku 5.5 on short Claude Managed Agents sessions would have cost 1.7x as much. Both figures are Anthropic-internal, directional and taken at default effort. The saving varies with turn count: a brief loop has less earlier conversation to read again, which leaves prompt caching less to discount.